A Claude Console organization's spend cap is a monthly limit that resets on the first day of each calendar month. The API credits included with Claude Max, Ultra, and Team plans follow a separate schedule: they refresh on the plan's billing cycle, or monthly if the plan is annual. As a result, the cap reset and the credit refresh can land on different dates.